A seller of medical equipment hates typing notes into her customer records after every call, yet she hesitates to let software write to them unchecked. She asks how trust in that kind of automation gets established.

One sales rep at Anthropic built a Claude Cowork skill that auto-updates Salesforce opportunities after calls. Claude takes the call context, fills in every required field, and writes the description, use cases, notes and next steps in the format he wants. He started with a validation step on every update. Only after enough manual checks confirmed that Claude was getting it right did he remove the validation and let it run.

Anthropic's guide "How teams at Anthropic use Claude Cowork" calls this progression, running a skill supervised and then running it scheduled, the Level 2 to Level 3 move among its five adoption levels, and says it saves hours per week.